SEP-2133 "Extensions" and SEP-3392 "Extension Lifecycle" are the two Specification Enhancement Proposals (SEPs) in the Model Context Protocol (MCP) that deal with the extension mechanism itself rather than with one particular extension. SEP-2133 is a Standards Track proposal created 2025-01-21. SEP-3392 is a Process proposal created 2026-09-25. Both have reached the status Final.